The team behind a multiplayer word game wants Claude to write daily puzzle hints. Their game server is a Java project built with Gradle, and the setup snippet a colleague passed along was XML meant for Maven, so it can't be pasted into their build file.

The Anthropic Java SDK, which gives Java code typed access to the Claude API, installs in Gradle with one dependency line:

```groovy
implementation("com.anthropic:anthropic-java:3.24.0")
```

The string holds the same three coordinates that the Maven form spells out in separate tags, joined by colons: group `com.anthropic`, artifact `anthropic-java`, version `3.24.0`. With that line in the build, the server can create a client with `AnthropicOkHttpClient.fromEnv()` and send hint requests through `client.messages().create(params)`.